Data settings on a Claude Console organization decide whether it can submit connectors for review in the Console. An organization with a setting such as zero data retention, HIPAA readiness, or a customer-managed encryption key can't submit them there; those three are examples rather than a complete list. The limit applies to sign-up from your connector, the beta Signing in with Claude feature that displays **Continue with Claude** when a person adds your connector. Such an organization goes through Anthropic support instead.